**Q: Claude Code blocks commands with a long `sleep` in them, correct? My `PostToolUse` hook relies on reading command output.**

That stopped being true in Claude Code 2.1.349. Commands with a long `sleep` now run instead of being blocked, on every provider. Such a command moves to the background at its timeout, or when you send a message.

This affects your hook: `PostToolUse` hooks get little or no output from a command with `sleep` that moves to the background. One setting avoids that:

```
CLAUDE_CODE_DISABLE_BACKGROUND_TASKS=1
```

It comes at a cost, though, because it turns off all background tasks, not only the ones involving `sleep`.